Wei's three-person startup has always done everything in the default workspace of the Claude Console and never made another. Now that Anthropic has approved the company's application for special access, Wei, the organization Admin, cannot get it to work there.

The default workspace itself may be the obstacle. A program is what Anthropic issues to an organization after approval, and in the Claude Console it applies to workspaces. Some programs, though not all, do not allow assignment to the default workspace. When the default workspace isn't working with a program, the fix is to assign a different workspace or to create a new one. Since Wei has no other workspace, he creates one and assigns it. The program will apply to API traffic from that workspace only when it meets the program's requirements.